ListToolsRequest is the Model Context Protocol (MCP) message that an MCP client sends to ask an MCP server which tools it provides. The server answers with a ListToolsResult, and that reply holds the complete list of available tools. With a GitHub MCP server, for instance, the client inside your application server sends the ListToolsRequest and receives the server's full tool list in return.